**Where should a model upgrade go for an agent we deploy from a file?**

*Our pipeline runs `ant apply` on every merge. A colleague wants to try the new model today with a quick API call and commit the change later. Any downside?*

Yes: your pipeline would stop. When `ant apply` manages an agent in Claude Managed Agents (beta) and the agent gets updated any other way, the next `ant apply` refuses to run.

Make the change in the agent's file. Put the `model` object there, holding the new model's ID and each setting you want to keep, such as `effort`, `speed` or `inference_geo`, because settings left out are reset on a model change. If your colleague only wants to experiment, give the new model to a copy of the agent and compare results there.